**Spotting a submitted plugin that resembles existing items in Claude**

A reviewer in a Claude Team or Enterprise organization gets help noticing when a member's plugin submission resembles something the organization already has. Opening such a request shows as many as three similar items on the review page, with a **Compare** link for every one. Among the pending publish requests, those that look similar to other items carry the tag **Possible duplicate**.